`roles/claude.admin` has two abilities that no other predefined IAM role in Claude Models on Google Cloud (Anthropic managed) offers. It carries the permissions checked on your Anthropic organization, where organization-level routes act on the whole organization rather than on one workspace. Granted on the project, it also lets its holder open the Claude Console. Neither `roles/claude.viewer` nor `roles/claude.user` provides either ability.